Archiving an agent in Claude Managed Agents (beta) also archives the scheduled deployment that uses it, in the same operation. An archived deployment is terminal and can no longer be modified. Deleting the agent has the same result on a delay: the next scheduled trigger detects the missing agent and archives the deployment then. In neither case is a deployment run recorded, and no further sessions are created.